**What the `managed-agents-secure` report contains**

`/claude-api managed-agents-secure` compares an agent, its environments and its vaults with Anthropic's secure deployment guide for Claude Managed Agents (beta). It belongs to the Claude API skill shipped with Claude Code.

```text
/claude-api managed-agents-secure
```

The report lists each setting to change with its recommended value, along with questions only you can answer. Nothing is modified. Update Claude Code and set up the `ant` CLI for the agent's workspace beforehand.